"If an attacker takes over one of our servers, can they carry the agent's login away and use it elsewhere?" asks a security architect whose threat model includes sophisticated adversaries. Anthropic's guide "Zero Trust for AI agents" addresses this at the Advanced tier of service authentication, with hardware-bound credentials and attested issuance. Advanced is the guide's highest tier: aspirational for most organizations, and the baseline for those with high-risk deployments or stringent regulatory requirements. The architect would bind authentication material to hardware identity, so that credentials cannot be exfiltrated from a compromised host. She would also root every service-to-service call in attested hardware, meaning hardware whose integrity has been verified. The guide states that this covers calls between production services too, so traffic among her own live systems gets no exemption.